**Our proxy normalizes requests by hoisting system messages into the top-level `system` field. I thought that was the proper format for Claude?**

Stop hoisting them. A mid-conversation `role: "system"` message that stays in place and is replayed verbatim passes the Claude API's preserved-thinking prefix check, which verifies that what precedes a replayed thinking block hasn't changed. Moving that message into the top-level `system` field invalidates every thinking block in the conversation. Since the move happens inside your proxy, callers can't see it and can't correct it. Any library, proxy or gateway should leave the message exactly where the caller placed it.